Following a Claude API message batch through PHP code means touching four fields, and the Claude PHP SDK spells each in camelCase. The token limit inside a request's `params` is `maxTokens`. The state polled on the batch is `processingStatus`. The reason a result's message stopped is `stopReason`. The label that ties a result entry to its request ends in two capitals: `customID`.

```php
$params = ['model' => 'claude-opus-5-6', 'maxTokens' => 1024, 'messages' => [...]];
$done = $client->messages->batches->retrieve($batch->id)->processingStatus === 'ended';
// for a succeeded entry from resultsStream():
echo $entry->customID, ' ', $entry->result->message->stopReason;
```